Anthropic's check on a customer-managed encryption key (CMEK) runs in response to three actions on Claude Platform and Claude Enterprise. It happens when the key is verified, when the key is attached to a workspace, and when the key is viewed on claude.ai. Each occurrence of any of these actions causes a check.